**Telling spend limit kinds apart in the Claude Compliance API**

*Q: New to this feed. When a usage credit spend limit gets set, how can I tell whether it was for the whole org or just one person?*

Check `limit_type`. In the Claude Compliance API activity feed (`GET /v1/compliance/activities`), the `extra_usage_spend_limit_created` and `extra_usage_spend_limit_updated` activities include this field, which names the type of spend limit that was created or updated. Example values are `organization`, `seat_tier`, `member`, `service` and `group`.

Those five are examples of a string field, so write code that tolerates other values. `limit_type` is also optional and nullable. The `extra_usage_spend_limit_deleted` activity has no `limit_type` field.